Copying a database URL unchanged into `pg_dump -d '<connection-string>'` isn't enough when you back up a Kubernetes deployment of self-hosted Claude Managed Agents ahead of an upgrade. The password stays out of the string and is typed at the prompt; a default install keeps it in the `cma-server-db` Secret. Certificate paths have to point at copies on the machine where the backup runs. As for which URL to start from, your server values file holds it under `migrate.database.url`, and `database.url` serves when that one isn't set.